One or two searches is the stated allowance for each billable service when Claude looks up procedure codes. A first search that misses the right code earns a single refinement, built from more specific wording in the note. After that retry Claude commits or proceeds to the next item, without repeating searches on the same one. This limit appears in the code-lookup step (Step 2) of the procedure-coding skill, which Anthropic publishes in the anthropics/healthcare GitHub repository.